# Decision Guide: Which Framework Entry Matches the Data in Question

Three of the frameworks in the Operations plugin's `compliance-tracking` skill, found in Anthropic's repository anthropics/knowledge-work-plugins, have a focus stated in terms of data. This guide shows which entry in the skill's table matches a given topic and which key requirements the skill attaches to it. The descriptions are the skill's short summaries.

**If the topic is data privacy in the EU,** the matching entry is GDPR. The skill names four key requirements for it: consent, data rights, breach notification and a DPO (data protection officer).

**If the topic is healthcare data in the US,** the entry is HIPAA. Its key requirements in the skill are protection of PHI (protected health information), access controls and audit trails.

**If the topic is payment card data,** the entry is PCI DSS, which the skill lists with no region. Encryption, access control and vulnerability management are its three key requirements.

Access control appears under both HIPAA and PCI DSS. Breach notification and consent are listed for GDPR alone.

**Once a framework is chosen,** the skill's gap analysis component measures the distance to compliance. A gap analysis compares the requirements with the current state. For PCI DSS, that could start by setting encryption, access control and vulnerability management against what is now in place. The component then calls for two results: a remediation plan that ranks the fixes by priority, and a timeline to compliance.